A veterinary clinic chain uses the Claude API to write follow-up emails after appointments. The prompt, written for an earlier Claude generation, says only "Write a follow-up for this visit." Now the developer is moving the feature to a current Claude model and wants emails that staff can send without rewriting.

For a prompt that moves from an earlier generation to a current Claude model, Anthropic's advice is to be specific: spell out exactly what should appear in the output. The old one-liner leaves greeting, length and content unstated, so the developer writes them down:

```text
Write a follow-up email for this visit. Greet the owner and the pet by name.
Summarize the visit in two sentences, list the home-care steps as a numbered
list, and end with the date of the next appointment.
```